**Q: I've generated my own build plan in the riv2025 agent demo. I assume I have to rebuild the Docker image before launching?**

Correct. In Anthropic's archived riv2025-long-horizon-coding-agent-demo repository, the prompts are baked into the Docker image, so a new `prompts/{name}/BUILD_PLAN.md` calls for a rebuild. According to the repository's CLAUDE.md, launching a new project otherwise follows the same steps as deploying the Canopy demo app, with `PROJECT_NAME={name}` added. After the rebuild, the commands are:

```bash
make update-runtime-env PROJECT_NAME={name}
make reset
```

From there you create a GitHub issue that references your project and trigger the agent workflow. The onboarding flow ends with Claude Code showing the monitoring commands.